**`lasts: "transcript"` on `$.state.set`**

`lasts: "transcript"` is an option of `$.state.set`, the call a mod (plugin code that extends Claude Code) uses to set a state value. Claude Code 2.1.333 added it on November 30, 2026. A value set this way comes back when the session is resumed or forked, follows a rewind, and survives compaction.

```
lasts: "transcript"
```